Staff at a climbing gym review a timeline of what their membership assistant did. The developer groups lookups under scripts by guessing from their order in the response, and the grouping is often wrong when `claude-opus-5-6` runs more than one script.

Guessing isn't needed, because every `tool_use` block from the Claude API has a `caller` field recording how the tool was invoked. Traditional tool use gives:

```json
"caller": {"type": "direct"}
```

Programmatic tool calling, where Claude's code calls the tool (code execution version `code_execution_20260120` or later), gives:

```json
"caller": {"type": "code_execution_20260120", "tool_id": "srvtoolu_abc123"}
```

Here `tool_id` equals the `id` of the `server_tool_use` block for the code execution run that made the call. The timeline can index those blocks by `id`, attach each lookup to its match, and list direct calls on their own.